**Our backend devs keep asking me for a "workspace ID". They already know the Google Cloud project ID. Where does this other value come from?**

It comes from the Claude Console. Everyone who calls Claude Models on Google Cloud (Anthropic managed) needs the workspace ID, so your developers are right to ask.

Collecting it belongs to the last step of account setup. Click **Open Claude Console** on the Claude page in the Google Cloud console, find the workspace ID there, copy it, and pass it on. The handoff matters because, of the predefined IAM roles, only `roles/claude.admin` on the project opens the Claude Console. A developer who holds only `roles/claude.user` can send messages but depends on you for the ID.